A developer who wants to hand off a bug fix or a code migration can delegate it to Claude from the terminal. Those two jobs are the examples Anthropic gives for the span of tasks that can be delegated this way. The agentic tool that supports this terminal-based work with Claude is called Claude Code.